A hospitality group's developer, Aiko, sends one request to add Claude to a new Slack channel and configure it at once. The response is HTTP 400, so she assumes nothing happened and marks the channel as untouched.

That assumption is wrong when the code at `error.details.error_code` is `slack_channel_set_up_settings_refused`. The beta Claude Tag endpoint Set Up Slack Channel (`POST /v1/organizations/claude_tag/slack_channels`) works in two steps: setting the channel up, then applying `settings`. This 400 code means the first step succeeded and `settings` was then refused. The channel stays set up with every setting unset, and the error's `details.slack_channel_id` holds the channel's identifier.

Aiko should record the channel as set up but unconfigured, save that identifier, and correct the refused settings. She can then repeat the request: a channel that is already set up is returned as the existing one, and `settings` is applied as an update applies it.